Most of the work of leaving Claude Opus 4.5 is the same whichever recommended replacement a team picks. After the November 23, 2026 deprecation, Anthropic named `claude-opus-5-6` and `claude-opus-5-5` as targets and pointed to one list of changes, written for the first and largely applicable to the second. That list is the Claude Opus 5.6 migration guide. Because the overlap isn't complete, a developer choosing Claude Opus 5.5 should compare the two models using "What's new in Claude Opus 5.6".